Who can see an environment in the beta Claude API comes down to two options: every account, or only the account that owns it. The owner-only option, `"account"`, is not available to API organizations and is rejected for them, which leaves the all-accounts option, `"organization"`. Organization type determines the default if a request makes no choice. The setting is the `scope` parameter of `POST /v1/environments`.

```json
{
  "name": "shared-environment",
  "config": {"type": "self_hosted"},
  "scope": "organization"
}
```